**Q: I'm new to the Claude Compliance API. If a member's role restricts what they can do, I assume that shows up in the organization settings response. Is that right?**

No, limits that come from a member's role are not reflected there. The `SettingRetrieveResponse` object, returned by `GET /v1/compliance/organizations/{organization_id}/settings`, holds the resolved settings in force for one organization at read time. Its values reflect the enforced state, but role-based limits on members are outside what it reports.

Two other properties help when you parse it. A given setting appears at most once in the list, so there are no duplicates to reconcile. The settings also come back in a fixed relative order.